The lead-finder skill in Anthropic's Small Business plugin requires a verification step before any row goes on a lead list. Claude is to confirm that the company still exists and still matches, by checking that its website resolves and that the business looks active. The skill's stated reason is that directories go stale and businesses close, and "a list with dead companies on it gets abandoned after the third bounce."